A Go service at a publishing house sends long manuscripts to Claude through the beta client. Nadia, who built it, has been guessing each request's size from its character count and wants a real figure.

Anthropic's Go SDK has a beta method for counting tokens: `client.Beta.Messages.CountTokens`. It takes a context and an `anthropic.BetaMessageCountTokensParams` value, calls POST /v1/messages/count_tokens, and returns `(*anthropic.BetaMessageTokensCount, error)`.

```go
// params is an anthropic.BetaMessageCountTokensParams
count, err := client.Beta.Messages.CountTokens(ctx, params)
if err != nil {
	return err
}
```

The params type is separate from the `anthropic.BetaMessageNewParams` that `client.Beta.Messages.New` accepts, so Nadia builds a distinct value for the count. The non-beta `client.Messages.CountTokens` calls the same path with `anthropic.MessageCountTokensParams` and returns `*anthropic.MessageTokensCount`.